Control over search queries and URLs is what separates the two ways of giving agents web access on self-hosted Claude Managed Agents. Where those queries and URLs have to remain in the operator's hands, agents should reach the web through the operator's own MCP server. Where no such requirement exists and the goal is topic research or reading current documentation, the built-in tools that run through the inference provider do the job: `web_search` and `web_fetch`.